A tool call in a Claude Managed Agents session sometimes stops and waits for the client to decide whether it may proceed. With `always_ask` in effect, calls pause this way, and with `auto` a call pauses if the server came to no determination. The client settles the question, allowing the call or refusing it, by posting a `user.tool_confirmation` event to `/v1/sessions/{id}/events`.